A first-year teacher planning a fractions lesson gets several attachments at once and wants the main plan to be the first thing she sees, ahead of the handouts and the observation form.

The `k12-lesson-plan-creation` skill, from the GitHub repository anthropics/k12-teacher-skills, accounts for this on its Word path, where each document is delivered as an editable Word file. It tells Claude to present the Word documents to the teacher together and to attach the lesson plan last. The reason is how chat surfaces display attachments: they stack them newest-first. The file attached last therefore lands on top. In practice, files such as `student_materials.docx` and `observation_template.docx` are attached earlier and `lesson_plan.docx` is attached at the end, which puts it at the top of the stack.